**Tests pass and the type checker is happy, but I'm not convinced my change really works. Can Claude Code try it for real?**

That is what the `/verify` skill is for. It confirms that a code change does what it should by building your project's app, running it and observing the result. Tests and type checks aren't what it relies on; the evidence comes from the running app.

```
/verify
```

If your project needs particular steps to build and launch, the `/run-skill-generator` skill writes a per-project skill that teaches `/verify` how to build, launch and drive the app from a clean environment.